Getting advice on Claude Code automations without having any project files changed is possible with a skill that only reads. It examines the code, produces recommendations and leaves the files as they were. That read-only skill belongs to Claude Code Setup, the Anthropic plugin kept in `plugins/claude-code-setup` within the anthropics/claude-plugins-official repository on GitHub.